**Q: I was skimming what Badger Maps offers in Claude, and it looked like both routes and check-ins can be created and updated. Did I read that correctly?**

You did, judging by the tool names in the Badger Maps (Standard) listing in the Claude marketplace. Routes have four tools: `create_route`, `get_route`, `list_routes` and `update_route`. Check-ins have three: `create_checkin`, `get_checkins` and `update_checkin`. Each group therefore includes a create tool and an update tool, plus at least one for retrieval. Neither group has a delete tool among the 21 tools listed; the only tool name starting with "delete" is `delete_account`. In the tool names, "checkin" is written without a hyphen.